**Q: My summarization prompt for Claude passed testing once. I assumed that's the end of it, but a teammate wants ongoing reviews. Necessary?**

Your teammate has it right: the Claude Cookbook guide "Summarization with Claude" (August 2024) recommends regularly evaluating and refining your approach. Its suggested steps are to analyze evaluation results for strengths and weaknesses, refine prompts for issues such as conciseness or completeness, try different chunking strategies for long documents, tune `max_tokens`, and add post-processing. Sampling parameters such as temperature are not supported on current Claude models, so they are not a tuning option there. The tests themselves can need refining too. In the guide's Promptfoo run, a `contains` check failed often, probably because some documents lacked the information required in the XML tags.